An operations engineer maintains a Claude Code plugin called `terraform-helpers` with her company's Terraform conventions. She currently spots pull requests that ignore the conventions and tells each author about the plugin afterwards. She would prefer that it be offered while the Terraform work is happening.

A `relevance` block in the plugin's `marketplace.json` entry makes Claude Code suggest it when Claude reads a `.tf` file or runs `terraform`:

```json
{
  "name": "terraform-helpers",
  "source": "./plugins/terraform-helpers",
  "relevance": {
    "topic": "Terraform",
    "signals": {
      "cli": ["terraform"],
      "filesRead": ["**/*.tf"]
    }
  }
}
```

The `cli` signal matches names of shell commands Claude has run this session, and `filesRead` matches paths of files Claude has read. The `topic` supplies the word in the spinner tip. Terminal users see the suggestion only after an administrator allowlists the marketplace in managed settings, and only if the plugin isn't already installed.